Kofi writes automation for his team's Claude Code setup. One of his scripts responds when a tool call is refused and signals that another attempt is possible. After upgrading, he wants to know what that signal now means to Claude.

His script is a `PermissionDenied` hook, and the signal is:

```
retry: true
```

Claude Code 2.1.331 changed what this tells Claude. The message is now to make the refused call again only if the user asked for that call.

Kofi therefore reviews his hook's assumptions. Returning `retry: true` doesn't tell Claude to repeat every refused call. Where the user asked for the call, it tells Claude to make it again; a call the user didn't ask for falls outside that instruction.